**Questions and answers: noisy results in a Plugins API security job**

These answers concern nightly jobs that check plugins in a Claude Enterprise organization using `content_scan`, the served version's scan result, and `reach`, the summary of how far that version reaches on members' machines and beyond.

*Every scanned plugin in tonight's response says `scan_unavailable`. Did they all change?*
Treat it as a sign that results might be unavailable. Leave out the `content_scan` tests for those plugins this run, and do not count the reading as a change when deciding what to download again. It deserves a flag in two situations: one plugin reads that way while others do not, or a plugin reads that way several runs in a row.

*The same plugin is flagged nightly with status `errored` and a `null` `reason`. Will it clear?*
It stays while the compliance configuration that blocked the scan remains in place. A job that tests for `errored` will flag it every time.

*After tightening the rules, the whole inventory is flagged. Why?*
Check for the strict test on a `null` `content_scan` or `content_scan.assessment`. Where content scanning is off, it can match every plugin.

*What does the other strict test add?*
Flagging each `reach` that is not `contained` picks up `privileged`, `null`, and any value added in the future. A `null` means unclassified.

*Can members lose access while a plugin is reviewed?*
Yes. There is a reversible option, which applies to organization-owned plugins, and there is a permanent option.